Lucía, a trainee on a platform team, is tracing how an agent's tool permissions appear in Terraform. She has followed the nesting down to the individual permission choices and is hunting for further fields inside them, wondering whether she has missed something.

She has not. In the `anthropic_beta_agent` data source of the Anthropic Terraform provider (public beta), which reads a Claude Managed Agents agent, the `bash` and `edit` tools each have a `permission_policy`, the permission policy for tool execution, with the options `always_allow`, `always_ask` and `auto`. The nested schemas of those three options list no attributes of their own. Paths such as these are where the nesting ends:

```
tools.agent_toolset_20260401.configs.bash.permission_policy.auto
tools.agent_toolset_20260401.configs.edit.permission_policy.always_ask
```

Although each option has the type Attributes, Lucía has no child field to reference beneath it for either `bash` or `edit`.